**Feature brief: a visible-reasoning panel for an order-lookup assistant on Claude Sonnet 5.6**

*Goal.* Staff ask the assistant about an order, and it calls tools to look up shipments and returns. While it works, a side panel shows what it is considering.

*Capability used.* Thinking on the Claude API lets Claude reason through a problem ahead of its answer, and it leaves to the developer the choice of how much reasoning is shown. For this panel, the application streams a summary of the thinking, renders it as it arrives, and then renders the answer.

*Agent behavior.* An agent built with thinking and tools can reason between its tool calls and can keep its reasoning from one turn to the next. On Claude Sonnet 5.6, reasoning between tool calls always appears in thinking blocks. With adaptive thinking, Claude thinks after a tool result when that result calls for it, so the panel may receive nothing new for some steps.

*Backend requirement.* What the panel displays is separate from what the backend returns to the API. Along with each tool result, the backend sends the assistant message unchanged, including all `thinking` and `redacted_thinking` blocks in order. Dropping all the thinking blocks makes Claude lose that reasoning even when no error appears. The tool runner sends the blocks back automatically.

*Cost note for planning.* One staff question with several lookups is one assistant turn spread over several requests. Thinking from the earlier requests stays in the context for as long as that turn continues, so the estimate must count it as input on each later request. A forecast that counts only the question and the tool results as input comes out too low whenever Claude has thought earlier in the turn.